Lucía read on a library's front page that it supported the latest dated version of the Model Context Protocol (MCP). Halfway through her integration, she found that OAuth was not implemented.

This risk was named in SEP-1730, the MCP SDK tiering proposal created on 2025-10-29. It rejected simply listing the latest MCP version an SDK supports, because version support may be incomplete, with "everything except OAuth" as its own example, and because version numbers alone do not indicate production readiness. Such a listing also gives no indication of maintenance commitment or issue response times, lacks security patch timelines, and does not communicate dependency update policies.

Lucía should ask for the SDK's tier instead of trusting the version line. Under the proposal, Tier 1 requires all conformance tests to pass, and Tiers 1 and 2 both require a published dependency update policy. The proposal is Final; the current specification is authoritative.